The "Bill to" field holds the company name that should appear on a Claude Team plan invoice. An organization Owner fills it in after checking "Use a different name on invoices" while adding or updating the payment method in Organization settings > Billing. Entering the company name there ensures it is reflected correctly on the invoice.